**Thinking blocks when another model takes a turn**

Thinking blocks, Claude's reasoning from earlier turns, outlast turns handled elsewhere. On models with preserved thinking, such as Claude Fable 5.1, two cases apply. A turn from another provider's model is added at the end of the history as `text` and `tool_use` content, and the earlier thinking remains valid. After a refusal, none of the permitted fallback models can read the refusing model's thinking, so the fallback answers without it. Once the conversation is back on the requested model, Claude reads both models' thinking.